Tomasz, a wedding photographer, added a skill to Claude from the directory this morning and is searching for a switch to activate it. He also wonders how to pause it in the off-season without losing track of it.

No activation step is needed. A skill installed from Claude's directory, the unified place for finding skills, connectors, and plugins, appears in Customize > Skills and is enabled by default. Claude can therefore use it automatically when it is relevant to what Tomasz asks.

For the quiet months, he can toggle the skill off at any time. Turning it off doesn't make it disappear: the skill stays in the directory, so he can re-enable it when bookings pick up again.